**My MCP server is written in Python. Does a Ruby client only talk to Ruby servers?**

It isn't limited to Ruby. The Ruby client in the Model Context Protocol (MCP) "Build an MCP client" tutorial (docs version 2026-07-28) supports Ruby, Python and Node.js servers. It checks the script's extension with `File.extname`, connects over the stdio transport with `MCP::Client::Stdio`, then initializes the MCP client and lists the available tools.

```ruby
command = case File.extname(server_script_path)
when ".rb"
  "ruby"
when ".py"
  "python3"
when ".js"
  "node"
else
  raise ArgumentError, "Server script must be a .rb, .py, or .js file."
end

@transport = MCP::Client::Stdio.new(command: command, args: [server_script_path])
@mcp_client = MCP::Client.new(transport: @transport)
@mcp_client.connect

tool_names = @mcp_client.tools.map(&:name)
```

Your `.py` server is launched with `python3`. Any other extension raises an `ArgumentError`.